A north star is the goal that a human-agent team (people and AI agents working together) is aiming for. Setting one makes the agents more proactive, according to Claude Academy's course "Building Effective Human-Agent Teams," because an agent that knows the goal can bring the team useful work toward it. Humans always set the north star.